A Claude Code session that begins with a quick formatting edit may turn into a large refactor that calls for a different model. You can change models partway through the session, choosing among the same models that the Claude app runs on, for example moving from Haiku to Opus as the job grows. The command that makes this switch is `/model`, typed directly in the running session.